**Smallest valid verdict bodies for Inference hooks?**

A verdict is the JSON that a Claude Enterprise organization's AI security server returns for each request, and `action` is its only required field. Send HTTP 200 whichever way you decide. This lets the request proceed:

```json
{"action": "allow"}
```

To block it, set `action` to `"deny"`. You can stop there or add the two optional fields: `deny_reason`, an explanation for the end user, and `reference_id`, your own identifier for the evaluation.

```json
{
  "action": "deny",
  "deny_reason": "This prompt appears to contain customer payment card data, which your organization's policy does not allow.",
  "reference_id": "scan_01HXPT4R9V"
}
```

The status code is identical in both cases, so `action` alone tells Anthropic which outcome you chose.